**Resumption plus threads, tools, batches: same flow everywhere?**

*Basic resume works. Can I reuse that logic unchanged on message threads and in batches?*

Don't assume so. Resumable Messages (beta) has dedicated rules for four combinations: the SDK, tools, message threads, and the Message Batches API. Look up the rules for each one you use.

Threads and tools show why. On a message thread, when a turn is unfinished and you have no usable resumption token, send the full conversation in a new create request, unless you only add a `user` message. Do the same if that request returns `thread_not_found`. Errors with a `thread_` code have their own handling too. With tools, retrying a resuming request can run server tools again, and the API bills each retry that it serves.